"The agent says the budget is done, so where is it?" asks the developer of a grant-writing assistant. The finished file exists inside the agent's sandbox, and the app has to hand it to the applicant.

In Claude Managed Agents (beta), deliverables leave the sandbox through the Files API. Whatever the agent writes to `/mnt/session/outputs/` appears in the list of files scoped to that session and can be downloaded from there. The developer tells the agent to save its work in that directory, then lists the session's files with the Python SDK:

```python
files = client.beta.files.list(
    scope_id="sesn_abc123",
    betas=["managed-agents-2026-04-01"],
)
for file in files:
    print(file.id, file.filename)
```

Passing a listed ID to `client.files.download()` retrieves the content. The list trails the agent slightly: a file shows up shortly after the agent finishes writing it, sometimes a few seconds after the session goes idle.